**Tracing a session-creation 400 in a `limited` environment**

When a request to start a Claude Managed Agents (beta) session returns 400 and the environment is `limited`, an MCP server host is one possible cause. Go through the servers declared by the session's agent, then those of the agents it lists for delegation (`subagents.predefined_agents`), then those listed for workflows (`workflows.predefined_agents`). Any host that the environment's `allowed_hosts` omits makes creation fail. To turn the check off altogether, the environment's networking has a setting for it: `allow_mcp_servers`, with the value `true`.